A string such as `"file_011CNha8iCJcU1wXNR6q4V8w"` is a file ID, the value that identifies one file in the Claude Files API. TypeScript code that acts on a single file passes this string positionally to the method. With Anthropic's SDK from version 0.119.0 (no beta header), the methods that accept it this way are `download`, `delete` and `retrieveMetadata` on `client.files`.

```typescript
const id = "file_011CNha8iCJcU1wXNR6q4V8w";
const meta = await client.files.retrieveMetadata(id);
const response = await client.files.download(id);
await client.files.delete(id);
```